Ingrid, a project coordinator at an energy company, asked a developer for a spreadsheet of the people in the field-engineers access group. The developer needs to know which columns the membership data can fill.

The Claude API's List RBAC Group Members endpoint, a beta organization endpoint for Claude Enterprise organizations only, returns one object per member of an RBAC (role-based access control) Group. In Anthropic's example 200 response, a member looks like this:

```json
{
  "created_at": "2024-10-30T23:58:27.427722Z",
  "email": "user@example.com",
  "rbac_group_id": "rbac_group_012rppKaSVsmTo6NqRDXQXNF",
  "type": "rbac_group_member",
  "user_id": "user_01WxYzAbCdEfGhJkMnPqRsTu"
}
```

That example offers five fields: a `created_at` timestamp, `email`, `rbac_group_id`, `type` and `user_id`. The developer loops over the response's `data` array, writes one row per object, and puts `email` in the first column because Ingrid recognizes colleagues by address.